A logistics startup runs a route-planning agent on its own servers and gives every customer conversation a separate container. The developer was about to invent a per-container token scheme, so that no container would hold a credential shared with the others.

Claude Managed Agents (beta, header `managed-agents-2026-04-01`) already issues such a credential for self-hosted sandboxes. A work item is the unit that gets claimed from an environment's work queue, and each claimed item can carry a `secret` field, named `Secret` in C# and Go. Anthropic issues that value for the one session. When the item carries it, the worker, meaning the process that runs the session's tool calls, authenticates with the secret.

The secret has a second job. If the route planner uses memory stores, the worker needs the secret to mount them, so a container that never receives it can't mount its stores.